**What Anthropic keeps when a device is verified for Remote Control**

When a member confirms with Touch ID or Face ID before steering a Claude Code Remote Control session, the fingerprint or face data never reaches Anthropic. The operating system or browser performs the check locally, just as it does for a passkey sign-in. Anthropic's record of the device consists only of its public key plus basic metadata, for example the display name, the platform, and the time of enrollment. That is how Trusted Devices handles biometrics.